**Sparing the estimator a second read of the drawing**

If a list of modelled features gives dimensions but not where they came from, the only way to check it is to go through the customer's drawing again. To avoid that, each feature in the estimating model is displayed with its dimension plus a citation: the view and zone where it was read, or the general note applied to it. No modelled feature is left out of this display. The rule is part of Gate 3, the review stop in the Claude for Manufacturing plugin's `rfq-to-quote` skill.